Claude can build custom interactive tools directly in a conversation. Trackers, organizers and goal systems are typical examples. The person using Claude describes two things: what they want to track, organize or build, and how the result should look and feel. Claude then designs a custom app with those features and that feel, tailored to the individual's goals. A bucket list builder for browsing and saving life experiences is one tool that can be made this way.